**Third-party platform terms of service and Claude**

A third-party platform's terms of service govern a person's use of Claude whenever that person accesses Claude via the third-party platform or service provider. The rule applies to those cases of access specifically. Anthropic flags this as an important note beside its explanation that, for commercial products such as Claude for Work and the Claude API, the Data Processing Addendum (DPA) is accepted by accepting Anthropic's Commercial Terms of Service.